**My config generator writes URLs out in full, so the vault entry says `HTTPS://MCP.Linear.app:443/mcp/` while the agent declares `https://mcp.linear.app/mcp`. Must I fix the generator?**

You can leave it alone. Claude Managed Agents matches a vault credential to an MCP (Model Context Protocol) server by comparing the credential's `mcp_server_url` with the server's URL, and the comparison is normalized instead of byte-exact. The scheme and host are lowercased, and default ports and trailing slashes are stripped.

Your two strings differ only in capital letters in the scheme and host, an explicitly written default port and a final slash, so they match and the token is injected. A different path, a different subdomain or a non-default port would break the match.